**Q: What was Zapier's "Code Red"?**

"Code Red" was a strategy that Zapier implemented in March 2023. The company paused its normal business operations and held a company-wide AI hackathon instead. According to Anthropic's Claude Enterprise case study on Zapier, the hackathon generated 150 ideas and 60+ submissions from a team of 360 people.

The case study presents the event as part of Zapier's commitment to AI adoption and says this cultural shift enabled its distributed teams to move faster and work more strategically. Zapier is a fully remote automation company that operates across global time zones.